**Q: Two worries about third-party legal skills: license terms, and bundled statutes going stale. Does Claude for Legal address either?**

Both are handled by gates in the `legal-builder-hub` plugin, the part of Anthropic's Claude for Legal that discovers and installs community skills. The license gate applies a license policy that depends on the deployment context, which can be personal, firm-internal or product-embedding. The freshness gate tracks whether the reference content bundled with a skill, such as regulations, statutes and procedures, has passed its verification window. It warns at invocation, meaning the warning comes when the skill is run.